**Proving that Claude Code data reaches the backend**

Mateo finished wiring Claude Code to his university lab's monitoring backend, and his supervisor asked a fair question: how do we know it works? He needs something specific to search for.

Claude Code's OpenTelemetry export offers a check for each kind of setup. When the setup exports metrics, Mateo starts a session and looks in the backend for the `claude_code.session.count` metric, which Claude Code emits when a session starts.

A colleague in the next lab configured logs only, so a metric is the wrong thing for her to look for. For a logs-only setup, the test is to submit a prompt in Claude Code and then check the backend for the `claude_code.user_prompt` event.

Finding the right name confirms the setup: `claude_code.session.count` for metrics, `claude_code.user_prompt` for logs alone.